Raw ticket bodies are never parsed by Launch Radar's orchestrator, which also lacks a Write tool, although it alone in its tier holds read-only connectors to Linear, Jira, Asana and Drive. That tier's toolset is `Read`, `Grep`, `Glob` and `Agent`. Classification of launches happens there with two inputs, the validated launch list and the user's calibration file, and with neither MCP nor network access. The worker that performs it in this anthropics/claude-for-legal Managed Agent template is `risk-classifier`.